**Q: How many branches does my Java result handler need for one item of a Claude message batch?**

Four. In the Anthropic Java SDK, each Message Batches API result is a `MessageBatchIndividualResponse`. Read its ID with `response.customId()`, then test `response.result()` for each possible outcome with `ifPresent`: `succeeded()`, `errored()`, `canceled()` and `expired()`.

```java
String id = response.customId();
response.result().succeeded().ifPresent(ok -> System.out.println(id + ": ok"));
response.result().errored().ifPresent(failed ->
    System.out.println(id + ": " + failed.error().error()));
response.result().canceled().ifPresent(canceled -> System.out.println(id + ": canceled"));
response.result().expired().ifPresent(expired -> System.out.println(id + ": expired - resubmit"));
```

A handler that checks only `succeeded()` and `errored()` prints nothing for canceled or expired requests. Log the custom ID in every branch, since results arrive in any order and position can't tell you which request a line belongs to.